**How can I tell which organization restriction Claude Desktop actually picked up?**

*I deployed our allowed-organization policy to a test machine, and honestly I can't tell whether the app got my new list or still has the old one. Is there somewhere to look?*

Yes. In Claude Desktop, go to Help > Troubleshooting > Generate Diagnostic Report to check the `forceLoginOrgUUID` value that the app read. That key is the policy Team and Enterprise administrators set to require logins to belong to a listed organization. Since Claude Desktop reads it at launch, quit and reopen the app after deploying a change, then generate the report. For multiple organizations, the policy should be a JSON array of UUIDs saved as one string.